**Waiting on thinking text is not a stalled connection**

A developer streaming from Claude Opus 5.6 sees no thinking text for a while and considers closing the connection to retry. Leave it open: this model, like Claude Sonnet 5.6, delivers a summary only once the reasoning is finished, and searching for a request option to speed that up won't turn one up. When the wait causes real timeouts, the place to look is the timer in the client or proxy, which should restart with each event or be raised.